Some of the top developer community questions about building with Claude on Vertex AI receive answers in a technical webinar featuring Ivan Nardini of Google Cloud and Roy Arsan of Anthropic. The same session covers best practices for building with Claude Code on Google Cloud and shows how the core capabilities of Claude Code correspond to real development workflows. It is available on demand at claude.com as "Ship Code Faster with Claude Code on Vertex AI".